**Is it fine to put my API key in the Anthropic provider block?**

*It's a quick experiment, so I figured I'd paste my Claude API key straight into the Terraform provider block. The key only lives in that one file, so what's the harm?*

It doesn't stay in that one file. Anything written in the Anthropic Terraform provider block also ends up in plan files, so a key or token placed there is copied into them. Don't write either one in the block.

At a terminal, run `ant auth login` instead, and the provider finds the active profile with no variable to set. In a pipeline, use a Workload Identity Federation profile. To tie a block to one credential, set its `profile` argument, which names a profile and not a secret.